# Self-test: name the Claude Code feature

Each scenario matches something from Claude Code 2.1.247 (August 26, 2026) or 2.1.248 (August 27, 2026).

1. You want a session with no built-in command-running tools and no influence from your own settings files.
2. Pushes to a very large repository are rejected, and you suspect the GitHub CLI token.
3. A pull request review used to fail on repository access after its cloud session had started.
4. An existing project's Claude API bill needs a methodical reduction.
5. Your organization wants its own tips in rotation.

**Answers**

1. `--restricted`, or `CLAUDE_CODE_RESTRICTED=1`, from 2.1.248. It dropped the built-in tools that run commands or code and `WebFetch`, except those named in `--tools`. It also confined file tools to the working directory, refused `bypassPermissions`, and ignored user, project and local settings files.
2. `/web-setup`. Version 2.1.248 made it warn when the token lacked the `workflow` scope, without which such pushes can be rejected.
3. `/ultrareview <PR#>`. From 2.1.248 it verified before launch that the GitHub account connected to your Claude account could access the repository, and it explained the fix.
4. `/claude-api cost-optimize`, from 2.1.247. It profiled spend, then took caching, token hygiene, batch, effort and model choice one measured change at a time. That release also gave the `/claude-api` skill Admin API coverage of organization members, invites, workspaces, API keys, rate limit reports, workload identity federation and CMEK.
5. `spinnerTipsOverride`. Version 2.1.247 added `tipsFile`, `label`, and `{id, text, cooldownSessions, priority}` entries, so custom tips rotated alongside the built-in ones.